Every few months, Samira emails staff at her accounting firm asking them to stop signing up for separate Claude accounts with their work addresses. New ones keep appearing anyway, along with the occasional side organization in Claude Console.

The "Restrict organization creation" toggle enforces what the emails only request. Once the firm's domains are verified, owners of the Claude organization see this toggle under Security on the Organization and access page. Turning it on prevents users from creating new Claude or Console organizations, including personal accounts, using any of the verified domains. Owners see the toggle once the domains are verified, so if Samira is an owner and can't find it, she should check whether domain verification is complete.